# Briefing: Pressmaster's reported results with Claude

**Company.** Pressmaster (Pressmaster.ai) is a software startup in North America and a Claude Platform customer. It extracts what founders and executives think and converts it into thought leadership for each channel where they need to appear. The company was built on a wager that the thinking, and not the writing itself, is the valuable part of content.

**Problem addressed.** Anthropic's case study says these leaders generally have opinions worth publishing but lack time. The established route called for weekly hour-long interviews, multiple editing rounds and approval cycles, and then a separate effort to repurpose the material for LinkedIn, newsletters and other channels. A single long-form piece could cost $500 to $2,000 before distribution, and producing the full content stack took one to three weeks.

**Result for corporate teams.** Publishing timelines for executive thought leadership dropped from one to two months to same-day turnaround, according to the case study. CEO and co-founder Raoul Plickat said of the old pace: "In today's fast-moving environment, that timeline is no longer practical." Marketing teams use the platform to interview leadership, generate a first draft and send it for approval in one motion, which lets them respond to policy changes, market shifts and industry developments.

**Results reported by users.** Users told of posts reaching hundreds of thousands of impressions, of speaking invitations, and of new business generated through their published perspectives.

**Engineering.** The case study also states that a growing share of Pressmaster's own codebase was being produced with Claude Code.